**I assumed Anthropic holds a protected copy of our MCP tunnel's private keys and would spot a leak before we did. Is that how Claude Enterprise works?**

No. The private keys of the certificate authority (CA) and the server certificate stay with you. Your organization secures the TLS private keys, the connect token, and the setup token with its own secrets-management controls.

Combinations of these secrets are dangerous. A connect token plus a setup token lets an attacker add their own CA, and a connect token plus either private key is also enough to run a proxy that Anthropic trusts and read your requests. Reporting is your duty too: if you suspect a compromise, notify your Anthropic account team.